# How to prepare a Python project that connects Claude to Wolfram Alpha

The Claude Cookbook recipe "Using the Wolfram Alpha LLM API as a tool with Claude", published April 3, 2024, gives Claude a tool for computed answers. Claude sends queries to the Wolfram Alpha LLM API, receives the computed responses, and draws on them to answer a user's question. These steps cover the groundwork in Python.

**1. Get an App ID.** Wolfram Alpha identifies your project by an App ID. Sign up with Wolfram Alpha and create a new one, which is free.

**2. Import the libraries and create the client.** The recipe uses `json`, `urllib.parse`, `requests` and the Anthropic Python SDK. Replace the placeholder `YOUR_APP_ID` with your actual AppID.

```python
import json
import urllib.parse
import requests
from anthropic import Anthropic

client = Anthropic()
WOLFRAM_APP_ID = "YOUR_APP_ID"
MODEL_NAME = "claude-haiku-5-5"
```

`MODEL_NAME` holds the Claude model that the recipe calls, `claude-haiku-5-5`.

**3. Write the request to Wolfram Alpha.** The query travels inside a URL, so the function `wolfram_alpha_query` first URL-encodes it with `urllib.parse.quote`. The encoded text becomes the `input` parameter, and the App ID becomes the `appid` parameter. The function begins like this:

```python
def wolfram_alpha_query(query):
    encoded_query = urllib.parse.quote(query)
    url = (
        f"https://www.wolframalpha.com/api/v1/llm-api?input={encoded_query}&appid={WOLFRAM_APP_ID}"
    )
    response = requests.get(url, timeout=30)
```

The request is an HTTP GET made with `requests.get`, and it carries `timeout=30`. Two services are now involved: `client` talks to the Claude API, and `requests` talks to Wolfram Alpha with the App ID.